**The lock message in my self-hosted Claude Managed Agents migration log has no process ID in it. How do I identify the blocker?**

Ask the database. Find the row in `pg_stat_activity` that belongs to the waiting migration and evaluate `pg_blocking_pids(pid)` on it. The result is the `pid` of the transaction in the way. The migration log line is the first place to look, and this lookup is the fallback for a line that has none.

To end the blocking transaction, substitute the value you found:

```sql
SELECT pg_terminate_backend(<pid>);
```

Be aware of the cost: the transaction's uncommitted work is discarded. If you can afford to let it complete, do that instead. Run `helm upgrade` again once the migration's Job has finished or failed.